# Two kinds of error in an `ant` script, compared

A shell script that drives Managed Agents through the Anthropic CLI (`ant`) can meet an error in two places, and each calls for different handling.

## A request that fails

An `ant` command sends an API call and gets an error back, as when the agent ID does not exist. The flag `--transform-error` selects fields from that error, mirroring what `--transform` does for a successful response:

```sh
ant beta:agents retrieve --agent-id bogus --transform-error error.message -r
```

Where the pieces are written depends on the release:

| Output | Before `ant` 2.17.0 | From `ant` 2.17.0 |
|---|---|---|
| Method, URL, status | stderr | stderr |
| Error message | stdout | stderr |

A script that used to find the message on stdout has to look at stderr after upgrading to 2.17.0 or later.

## An error event inside a session

The second kind arrives as data. While `ant beta:sessions:events stream` is open, the session can emit an event of type `session.error`, with its description in `error.message`. This event is not a reason to stop, since the session may retry. The loop should report it and read the next event. With a stream transform that maps `err:error.message`, the `case` branch looks like this:

```sh
session.error) printf '\n[Error: %s]\n' "$(jq -r '.err // "unknown"' <<<"$event")" ;;
```

There is no `break` or `exit` in the branch. The loop that contains it (which needs `ant` 2.14.1 or later and `jq`) ends on `session.status_idle` or `session.status_terminated` instead.